So that an advisor knows an alternative investment platform was checked and nothing was guessed, an empty result still earns a line in the client review prep doc. That line reports that the platform held nothing for the household and names what was searched (for `NOTHING FOUND`) or what was asked for (for a count of none). A `PARTIAL` read from a connected platform gets different wording: "— alts coverage not checked; run /alts-brief if this household holds alternative investments". Both outcomes belong to the held-away alts check of the `/pre-meeting` skill in Anthropic's Claude for Financial Advisors plugin.